**The `messages` parameter in a follow-up request**

The `messages` parameter of `client.messages.create` carries the whole conversation to the Anthropic API. In a follow-up request it holds three entries at once: the original user question, Claude's assistant reply and the new user message. In this Python example, `client` is the API client, `model` holds the model name and `answer` is the text of Claude's first reply:

```python
messages = [
    {"role": "user", "content": "Define quantum computing in one sentence"},
    {"role": "assistant", "content": answer},
    {"role": "user", "content": "Write another sentence"},
]

message = client.messages.create(
    model=model,
    max_tokens=1000,
    messages=messages,
)
```